Anthropic's published cost-saving measurements for the Claude API show the direction and rough size of each effect; they are not guarantees. Per-model figures change with each model release, and the current ones are found on the Pricing and Cost Optimization pages, which take precedence over any measured figure quoted elsewhere in the cost workflow. A number becomes true for a particular project only after validation on that project.